**A design-discussion assistant that leaves the code alone**

Consider a tool where engineers talk through refactoring ideas with a Claude 4.6 or later model and want files changed only when they say so. A prompt can steer Claude that way, starting from the line "Do not jump into implementation or change files unless clearly instructed to make changes." The rest tells Claude to supply information, do research and give recommendations whenever intent is ambiguous, and to implement only on explicit request. The sample version is wrapped in `<do_not_act_before_instructions>` tags.